Saying "About 5%" is often more honest than saying "4.73%", because the two decimal places can suggest more certainty than an estimate warrants. Rounding appropriately is therefore one of the ways Claude is told to avoid false precision. The instruction comes from the statistical-analysis skill, under its heading "Anchoring on Specific Numbers", in the data plugin that Anthropic keeps in the anthropics/knowledge-work-plugins repository on GitHub.